Aiko, an intern on a finance data team, has two LlamaIndex query engines, `lyft_engine` and `uber_engine`, one per annual filing. Her last step is to combine them into one object that accepts a question about both companies.

That object is LlamaIndex's `SubQuestionQueryEngine`, which splits a complex query into sub-questions. The Claude Cookbook recipe published March 1, 2024 imports it from `llama_index.core.query_engine` and builds it with `from_defaults`, passing a list of tools in Python:

```python
from llama_index.core.query_engine import SubQuestionQueryEngine
from llama_index.core.tools import QueryEngineTool, ToolMetadata

query_engine_tools = [
    QueryEngineTool(query_engine=lyft_engine, metadata=ToolMetadata(
        name="lyft_10k", description="Provides information about Lyft financials for year 2021")),
    QueryEngineTool(query_engine=uber_engine, metadata=ToolMetadata(
        name="uber_10k", description="Provides information about Uber financials for year 2021")),
]

sub_question_query_engine = SubQuestionQueryEngine.from_defaults(
    query_engine_tools=query_engine_tools
)
```

The tool list is the only argument. The recipe set Claude Opus 5.5 (`claude-opus-5-5`) earlier through `Settings.llm`.